Before an experimental feature or a new model capability becomes part of the standard Claude API, how does a developer get access to it? Consider someone who wants to define a reusable, versioned agent with Claude Managed Agents while that feature is in beta. The feature requires the value `managed-agents-2026-04-01`. Values like this one, which grant early access on Claude Platform, are called beta headers.